**Can the Claude apps gateway charge teams more than our provider bills us? We do internal chargeback at cost plus 20%.**

It can. Set `multiplier` in the `pricing` block of `gateway.yaml` above 1, up to a maximum of 10:

```yaml
pricing:
  multiplier: 1.2
```

This meters every request at 120% of the price. A markup requires Claude Code v2.1.271 or later on every gateway replica. If your configuration has an `admin:` block, the markup also applies to spend limits: the meter counts 120%, so developers reach their caps sooner. When the gateway also sends its rates to signed-in clients through managed policies, developers need Claude Code v2.1.271 or later to see the markup.